Setting up Claude API access in Rust or PHP means installing two packages instead of one. A Rust project runs `cargo add tokio --features macros,rt-multi-thread` for Tokio and `cargo add anthropic` for the crate that is the Anthropic Rust SDK. A PHP project names Guzzle and the SDK in the same line, `composer require "anthropic-ai/sdk" "guzzlehttp/guzzle:^7"`, where `anthropic-ai/sdk` is the Composer name of the Anthropic PHP SDK.